A strong sign of both engagement and intent is that someone registers for an event or attends one. Reading a particular page of documentation says something narrower: the person is researching one feature, which becomes a high-value signal on the condition that it connects to an expansion area. The document behind both readings is the "Common Room Signal Types — Interpretation Guide", a reference for account research in the Common Room plugin, which classes them as community (2nd-party) signals.